optimize-many-listings is the skill in the Claude marketplace plugin SEO Optimize Listing for Etsy that improves the titles, tags and descriptions of many Etsy listings in one go. It provides a preview and approval before changes go to Etsy. The skill is meant for when a seller wants to optimize several listings, a shop section or the whole shop.